**Briefing: the Unbounce Landing Page Builder plugin for Claude**

Unbounce Landing Page Builder is a plugin in the Claude marketplace, listed at claude.com/marketplace/plugins/unbounce-landing-page-builder. Its stated purpose fits in one line: "Author and manage Unbounce landing pages through Unbounce MCP." Unbounce MCP is the route through which the plugin works with Unbounce pages, and it offers named tools for that work.

*What the plugin contains.* There are five components. One is a connector, called Unbounce, which connects to mcp.unbounce.com. The other four are skills, each written for one kind of job:

- mcp-ai-builder-authoring
- mcp-feedback
- mcp-modernize
- mcp-page-authoring

*The skill that does not work on pages.* Three of the four skills concern building, editing or rewriting landing pages. The exception is mcp-feedback, whose subject is the Unbounce MCP tools themselves. It records what a user has to say about those tools and delivers it straight to the team by way of the `submit_feedback` tool, so the user does no copying and pasting. The range of feedback is wide: a bug, praise, a feature request, confusion, or anything else. A user who finds one of the tools hard to understand is covered by this skill, and so is a user who wants a new feature or who only wants to say that something worked well.